**Five tiers by three effort notches: fifteen runs or about eight**

Take a hypothetical lineup of five Claude model tiers and three effort notches. Testing everything means fifteen cells, while following only the boundary of acceptable quality means around eight, and the omitted cells are the pricey ones. The sum replaces the product. Whether that saves real money depends on the eval, given that a complete grid ran to only about $20 all-in in one measured program. With costs that low, the main benefit is a plan that can be committed to beforehand. This boundary-following method is the staircase walk.